`rbac_group_member` is the object the Admin API sends back after a person is successfully added to a Claude Enterprise group with `POST /v1/organizations/rbac_groups/{rbac_group_id}/members`. It carries `rbac_group_id`, `user_id`, `email` and `created_at`. The add is not idempotent, meaning a repeat does not simply succeed again: if the person is already in the group, the response is a 400.

```json
{
  "type": "rbac_group_member",
  "rbac_group_id": "rbac_group_01UvWxYzAbCdEfGhIjKlMn",
  "user_id": "user_01AbCdEfGhIjKlMnOpQrSt",
  "email": "jane@example.com",
  "created_at": "2026-07-09T18:00:00Z"
}
```